A reviewer at a design agency, Lucía, ran a check on a colleague's Claude Code plugin and it reported a failure. The colleague replied that the plugin starts up and works fine on his machine, so the failure must be harmless.

Lucía should still withhold approval. The plugin is a mod, meaning it runs code inside Claude Code with the user's permissions, and some failures of `claude plugin validate` don't stop a mod from loading. A mod that loads has therefore not necessarily passed.

When she checks the fixed version, she runs the command on Claude Code v2.1.323 or later:

```bash
claude plugin validate ./some-mod
```

On those versions, a long list continues on more lines with the same label. She reads every `hooks:` line, which names events the mod receives, and every `calls:` line, which names mods API methods it calls, instead of stopping at the first of each.